To compress and re-encode video files, a Claude marketplace plugin relies on a command-line tool invoked as `videorecompress`, which is the VideoRecompress Studio CLI. The component that uses this CLI is contenta-video. Alongside it ships a second component, Videorecompress Studio, that runs on the user's own computer. These two pieces together make up the VideoRecompress Studio plugin for Claude.